**Which proxies to trust, and expiring Google tokens, in gateway logs**

Only a proxy that appends the connecting address to `X-Forwarded-For` on its own should be listed under `listen.trusted_proxies`, according to log hints revised in Claude Code 2.1.318. That release also started warning in the log ahead of the expiry of a Google access token obtained from a federation (`external_account`) credentials file. Both messages come from the Claude apps gateway.